After swapping in a different Claude model, Aiko's travel-booking agent fails every request with a 400 error. The requests still carry the fixed reasoning allowance and the beta for reasoning between searches that worked on Claude Opus 4.5.

The cause is thinking type `"enabled"`, which turns on extended thinking with `budget_tokens`. Among the models listed by thinking type for Claude Platform, five accept it: Claude Mythos Preview, Claude Opus 4.6, Claude Sonnet 4.6, Claude Opus 4.5, and Claude Haiku 4.5. All the other listed models return a 400 error for `"enabled"`.

Aiko's fix is to move the agent to adaptive thinking. She keeps reasoning between flight and hotel lookups, because on models that reject `"enabled"`, adaptive thinking interleaves between tool calls with no beta. The `interleaved-thinking-2025-05-14` beta has no effect on those models, so she can remove it.